**How to set up a folder and run a legal research memo in Claude Cowork**

1. **Gather the inputs.** On your machine, put three things in one folder: the research request, the relevant facts and a prior memo in your house format. A folder named `Research / Acme-Indemnification-Q` might hold `research-request-and-facts.docx` and `memo-template-house-format.docx`.

2. **Select the folder.** In the Claude desktop app, click **+ Add folder** and choose it. This becomes the working folder: Claude reads from it and writes the memo back to it. Since the facts are there, the memo applies the law to your situation and does not just restate it in the abstract.

3. **Save it as a project.** Doing so keeps your memo format, instructions and memory attached when the next question arrives.

4. **Add connectors for the tools Claude should use.** A connector lets Claude work directly with one of your systems. CoCounsel Legal (Thomson Reuters) surfaces the case law and regulatory guidance. With Microsoft 365, the memo arrives as a Word document in your house format, saved to SharePoint, so there is no chat reply to reformat. With iManage, Claude pulls prior memos on the same question from the matter workspace and builds on what the team already knows.

5. **Paste the prompt.**

```
Research this question. Surface the relevant case law and regulatory guidance via Thomson Reuters and draft a research memo: question presented, short answer, the discussion grouped by authority, and a list of open issues. Cite every proposition to the source you relied on.
```